**One query, both sides of the boundary**

Lena, a business intelligence developer at a hotel group, asks Claude in Slack to run a BigQuery job. The job runs in a project outside the company's Google service boundary but reads a dataset inside it. The rules letting Claude in are already there, yet the job fails.

When one request from a Claude Tag Google Cloud identity connection uses resources both inside and outside a VPC Service Controls perimeter, it also needs an egress rule on top of the ingress rules. Lena's administrator keeps it tight, allowing only the identity that calls the Google API (the service account, or the federated identity if the connection names none), only the API, and only the outside project that the request uses.

This rule lets that identity move data out of the perimeter to that project, within its IAM roles.